The on-fail extension is the frontier Claude tier's low-effort cell, placed above the grid of model tiers and effort levels in an eval-driven cost search. It is probed when the top row's low-effort cell fails the quality floor and that row's passing cells price near the extension tier. Its cost is projected from a token profile matched to its effort. No other move in the search goes upward, and none other can recover a tier that the cost-plausibility screen wrongly excluded from the grid.